# Pull request: add a "latest messages" preview to the session viewer

**Summary.** Our viewer for Claude Enterprise local sessions (Claude Code, Cowork, and other products running on users' machines) now opens with the newest messages, fetched from the Compliance API with a Compliance Access Key.

**Request.** The existing full download calls the session path plus `/messages` and receives messages oldest first:

```bash
curl --fail-with-body -sS \
  "https://api.anthropic.com/v1/compliance/apps/sessions/local/clls_01HxKpLmNoPqRsTuVwXyZaBc/messages" \
  -H "x-api-key: $ANTHROPIC_COMPLIANCE_ACCESS_KEY" \
  -H "anthropic-version: 2026-10-21"
```

The preview appends `?order=desc` to that URL. Both responses have the same layout: a `session` envelope, a paginated `data` array of unmasked messages, and `next_page`.

**Changes**

- The cursor cache key grows from `session_id` to `(session_id, order)`. The API ties each cursor to the session and sort order that produced it and answers 400 (invalid cursor) to a mismatch, so the download's cursors can't serve the preview.
- Each cache entry stores the time of its walk's first page. A cursor expires 24 hours after that moment and then also returns 400. "Load more" handles expiry by repeating the request with no `page` parameter and replacing the displayed messages, because the fresh walk reflects the current retention boundary.
- The header shows `session.tags`, for example `{"cost_code": "CC-4410"}`. No extra call is needed, since the messages endpoint returns tags just as the list and retrieve endpoints do, in the format of a chat's `tags` object. Users can set tags only on Claude Code or Cowork sessions outside a claude.ai project, and only in eligible organizations.

**Testing.** Sent an oldest-first cursor with `order=desc` and confirmed the 400.